**I added `name+test@example.com` as a tester, but my Claude account is `name@example.com` and sign-in is refused. Aren't those the same person?**

They aren't the same address as far as the **Test users** list is concerned. For a Sign in with Claude OAuth app (beta), each entry on that list has to match the email address of the Claude account exactly, so `name+test@example.com` and `name@example.com` count as two different addresses. The one thing ignored is letter case: `Name@Example.com` would match an account registered as `name@example.com`. To fix it, go to the app's **Settings** tab in the Claude Console, add `name@example.com` under **Test users**, and click **Save changes**.